**Worked example: researching an invention with Patlytics**

Suppose an engineer has designed a folding bicycle lock and wants to find related patents using the Patlytics connector, a Claude marketplace plugin for patent search.

Her first draft of a query is "folding bike lock." The Patlytics listing advises that, since the search is semantic, results improve with a richer description, one that explains how an invention works, what problem it solves and what its components are. She rewrites the query in plain prose: a lock of hinged steel plates that collapses flat, meant to solve the problem of carrying a bulky lock while riding. From a description like this, the listing says, the connector returns the most relevant patents.

If she already knows one close patent, she may anchor the semantic search to it as a reference patent. For any patent that looks important, she uses patent lookup, which supplies the bibliographic data and the full claims.

Next she turns to the scientific literature. The connector's non-patent literature search runs through OpenAlex.

Finally, she checks what has already been saved. The connector can list her organization's Workspace patents as well as her Patent Vault.

At each stage, whether searching patents, reading claims, searching literature or pulling saved patents, Patlytics says the work goes through structured, predictable tools and not a black box.